**`_type()` and `com.anthropic.core.JsonValue`**

`_type()` is the accessor for a required one-value `type` field in Claude Java SDK v3 (API version `2026-10-21`). It returns a `com.anthropic.core.JsonValue`, and the enum-returning `type()` has been removed from those classes. A check on a beta Managed Agents agent message event reads:

```java
if (message._type().equals(JsonValue.from("agent.message"))) {}
```

Unions are unaffected in how you inspect them: `is*()`, `as*()` and the visitor behave as before.